Digital voice assistants that answer calls at dealerships are among the products of a medium-sized North American company profiled in an Anthropic customer case study. More than 150 customer-facing reps work there, out of a staff of nearly 500. The business makes vertical AI solutions, which are tailored to the automotive industry, and its customers are dealers and OEMs. That company is Impel, and the case study is titled "How Impel is building an agent for every job with Claude."